**`@claude review` after a pushed fix**

`@claude review` is the comment to post when the **Claude Approvals** check stays held after you push a fix and no new review starts. A failed Code Review from an earlier commit can keep holding the check even though the fix is in. Post a new comment on the GitHub pull request with nothing else in it; doing so takes write access.

```
@claude review
```